**To project owners: what to do when you upgrade a claude.ai project**

Our platform team labels claude.ai projects with project tags, using the beta project tag endpoints on Claude Platform. Upgrading a classic project archives it and creates an upgraded project in the new projects experience. Please help us keep the tags accurate.

**Send us the new ID.** Open the upgraded project and look at the address bar. The ID begins right after `/project/` and ends before any question mark. We need it because new work runs in the upgraded project. The old classic ID still works with the endpoints, but a tag that we set with it after the upgrade stays on the classic project and is not passed along.

**Check which tags arrived.** The upgraded project normally receives the tags of the classic project. If your upgrade happened on or before November 30, 2026, the tags might have to be added again, so tell us the date and list anything missing.

**Expect usage in two places.** Chats and sessions that started before the upgrade stay where they were: their usage goes on counting under the classic project and its tags. A tag added only to the upgraded project won't cover them.

**Tag a classic project yourself if we ask.** Sometimes we can't get the ID of a classic project. Anyone who can edit that project is able to tag it in claude.ai, with no API request involved.